**`tool_configs`, `configs`, and `confirm`: shared by both toolset classes**

`tool_configs` (`toolConfigs` in TypeScript), `configs`, and `confirm` are the options taken by `BetaAbstractComputerToolset20260801`, the beta class for the computer use tool in the Claude Python and TypeScript SDKs. You pass each one just as you would to the browser toolset class. Three browser features have no counterpart on the computer class: it has no URL policy, no file policy, and no state report.